**If I just ask to see my rollup rules in TRES Finance, it won't kick off the whole analysis, right?**

Right. The tres-rollup-rules skill in the TRES Finance plugin for Claude Code routes by request. "Show my rollup rules" goes to a listing section that displays existing rules and then stops. "Delete a rollup rule" goes to a separate section for deletion. The full pipeline, Steps 0–6, runs when you ask to suggest, create or propose rules, say there are too many transactions, or ask to roll something up. That pipeline is the main flow, and the skill calls it data-driven discovery: Claude finds rollup candidates in the data, validates each one against real transactions, and then presents and creates them.